**Q: If a company holds more cash than debt, its equity value in the dcf-model skill ends up higher than its enterprise value from that adjustment. Correct?**

Correct. The dcf-model skill in Anthropic's anthropics/financial-services repository defines the adjustment in its enterprise-to-equity bridge this way:

```
Net Debt = Total Debt - Cash & Equivalents
```

The sign decides the direction. A positive result is net debt, which is subtracted from enterprise value (EV) and reduces equity value. A negative result, which arises when cash exceeds debt, is called net cash; it is added to EV and increases equity value. The skill's data validation checklist also tells Claude to verify net debt versus net cash, describing that check as critical for valuation.